Silence in the proxy log counts as a failed test, just as an unexpected code does. If you check `mcp-proxy` within 2 minutes of a member's tool call through a Claude Enterprise MCP tunnel and see no `request completed` entry for it, the tunnel isn't verified. The same holds when the entry exists but your MCP server's `status` differs from `200` and `202`, leaving aside the normal `401` before sign-in. In both situations, go on to find where the request failed.